**We imported conversations from another team's old account. Our history is append-only, so all their thinking should reach Claude Opus 5, correct?**

Clean history doesn't guarantee it. The API can leave out a thinking block that a different account produced if that account is no longer in good standing. This applies to requests to Claude Fable and Claude Mythos models, Claude Opus 5, Claude Opus 5.5, Claude Opus 5.6, Claude Sonnet 5.5, Claude Sonnet 5.6 and Claude Haiku 5.5.

Nothing fails when it happens: the request succeeds and the model answers without that block's reasoning. The cause is where the block came from, not a change to your messages, so the fixes for edited history, such as staying append-only, won't bring the reasoning back.